Reviewing a teammate's pull request, Samir notices that the returned configuration contains a network setting nobody wrote. The request restricted the container to one host, and the reply mentions MCP servers as well.

This is normal for the Claude API's beta Create Environment endpoint, `POST /v1/environments`. With `limited` networking, `allow_mcp_servers` permits outbound access to MCP server endpoints configured on the agent, beyond those listed in `allowed_hosts`. It defaults to `false`, and the returned environment spells that default out. A request that sent only `type`, `allow_package_managers` and `allowed_hosts` gets this back in `config.networking`:

```json
{
  "allow_mcp_servers": false,
  "allow_package_managers": true,
  "allowed_hosts": ["api.example.com"],
  "type": "limited"
}
```

Samir's team does plan to give the agent an MCP server whose host is not in `allowed_hosts`. He asks the teammate to add `"allow_mcp_servers": true` to the `networking` object of the request.